An adverse event or suspected adverse reaction can be missing from the Investigator's Brochure (IB), package insert or device labeling, or it can appear there without the specificity or severity actually observed. Either case makes it "unexpected". For trials where an IB is not required or available, the comparison is with the risk information in the protocol, as amended, and an inconsistent event is unexpected. This definition is set out in the protocol template of the clinical-trial-protocol skill, in Anthropic's anthropics/healthcare GitHub repository.